During a code review, an engineer at a bookshop chain notices that a colleague's MCP tool sends the same result twice: once as typed data and once as a JSON string. It looks redundant, and she is about to ask for the string to be deleted.

The string should stay. The tool-design reference for the `build-mcp-server` skill, in the `mcp-server-dev` plugin of anthropics/claude-plugins-official, says: "Always include the text fallback — not all hosts read `structuredContent` yet." Here `structuredContent` is the typed output field from the MCP spec, paired with an `outputSchema`. The text block in `content` is there for backward compatibility with hosts that ignore that field. The reference's pattern returns both:

```typescript
return {
  content: [{ type: "text", text: JSON.stringify(data) }],  // backward compat
  structuredContent: data,                                    // typed output
};
```